While bringing an AI security server up, a Claude Enterprise organization can have Inference hooks inspect only a portion of traffic. Sampling happens once per request and holds for that conversation turn, so a single conversation may end up partially inspected. Choosing **Block the request** as the failure handling doesn't affect the unsampled part: those requests and files go through unchecked. Full coverage takes a value of 100, and 0 means no inspection. The setting is **Requests inspected (%)**, in the **Rollout** area.